Roughly 30 percent more tokens for the very same text is what to expect when moving from Claude Haiku 4.5 to Claude Haiku 5.5, though the precise figure varies with content. Cost estimates, prompt counts, and `max_tokens` settings based on the older model all need a second look for that reason. The increase comes from the newer tokenizer, which Claude Haiku 5.5 shares with Claude 4.7 and later models.